Building a board deck, drawing insights from company data, and asking natural-language questions about projects, contacts, and financials are uses that one Claude marketplace listing claims for its integration. That listing is Campfire, which brings data from a Campfire enterprise resource planning (ERP) system into Claude. It describes these tasks, along with making informed decisions, as a native part of the user's AI workflow.